Claude Code saves the transcript to disk as you work, so a storage problem puts recent messages at risk when you resume. A full disk calls for freeing space and carries the code `ENOSPC`. An exceeded quota, code `EDQUOT`, has to be raised or cleared. Lost write access to the transcript location, reported as `EACCES`, `EPERM`, or `EROFS`, has to be restored. You can read which code applies in the warning below the input box, for instance `Transcript writes are failing (disk full — ENOSPC) · recent messages may not be saved for resume`.